Code that cares about a single kind of citation can test for it directly in the Claude API C# SDK. Character, page and content block locations are picked with `TryPickCitationCharLocation`, `TryPickCitationPageLocation` and `TryPickCitationContentBlockLocation`. The search variants add an "s": `TryPickCitationsSearchResultLocation` and `TryPickCitationsWebSearchResultLocation`. These methods are called on `TextCitation`, the union that every item of `TextBlock.Citations` has as its type, and switching on `.Value` is the other option.

```csharp
foreach (var citation in text.Citations ?? [])
{
    if (citation.TryPickCitationPageLocation(out var page))
        Console.WriteLine($"{page.CitedText} (from page {page.StartPageNumber})");
}
```